# Reference card: what a streamed Claude thinking block contains

When a Messages API response with thinking is streamed, each thinking block is updated by two kinds of `content_block_delta`.

| Delta type | Shape | Role |
|---|---|---|
| `thinking_delta` | `{"type": "thinking_delta", "thinking": "..."}` | Text for the block's `thinking` field |
| `signature_delta` | `{"type": "signature_delta", "signature": "..."}` | Sent immediately before `content_block_stop`; the API verifies the block's integrity with it |

The text inside the thinking deltas depends on the thinking display setting, which has four values.

| Value | Beta? | Text in the deltas |
|---|---|---|
| `"omitted"` | No | None. Claude 4.7 and later models and Claude Mythos Preview use this by default. |
| `"summarized"` | No | A summary of Claude's reasoning. The model determines whether it streams during thinking or arrives once reasoning has ended. |
| `"updates"` | Yes | Only progress updates, which some models write between tool calls. |
| `"titles"` | Yes | Short titles stating what Claude is working on, never more than one per delta. |

**Empty strings are valid.** Under `"omitted"` or `"updates"`, a block holding reasoning still sends one or more `thinking_delta` events with `"thinking": ""`, followed by its signature. A block that does have text can open with empty deltas too, so a first blank delta doesn't prove that the block will stay blank.

**Minimal handling of a parsed event in Python:**

```python
delta = event["delta"]
if delta["type"] == "thinking_delta" and delta["thinking"]:
    print(delta["thinking"], end="")
elif delta["type"] == "signature_delta":
    signature = delta["signature"]
```

The check on `delta["thinking"]` skips blank deltas for display, and the signature is stored separately from the visible text.